**Q: Edited my setup script, went back to an idle Claude Code cloud session, new tool is missing. Why?**

In an Anthropic-hosted cloud environment, restoring a session's VM after it has been idle doesn't run the setup script, which is the Bash script that provisions the VM before Claude Code launches. Your session came back without the new step having run. An existing hosted session picks up a script change only when its VM was reclaimed and is rebuilt.

You have two ways to get the tool immediately. Run the new commands directly in the session you already have open, or start a new session, since changing the setup script makes it run again to rebuild the environment cache.